The replacement procedure for a Claude Enterprise MCP tunnel with the banner "This is a beta tunnel" has seven steps in a fixed order:

1. Set up a new tunnel.
2. Add the new connectors.
3. Move members to the new connectors.
4. Remove the old connectors.
5. Stop the old install.
6. Archive the old tunnel.
7. Delete the old credentials.

The procedure exists because such a tunnel can't be upgraded in place.